A local-history society digitized about 700,000 words of newspaper clippings, and a volunteer programmer wants to load them all into one request to Claude Opus 5.5. His rule of thumb, learned on older models, says that a million tokens holds roughly 750k words.

That ratio belongs to models that came before Claude Opus 4.7. The tokenizer, which splits text into the tokens that a model counts, changed with Claude Opus 4.7. On this current tokenizer, 1M tokens corresponds to roughly 555k words, or about 2.5M Unicode characters.

By that estimate, 700,000 words overflows the 1M-token context window of Claude Opus 5.5, even though it would have fit under the older ratio. The volunteer needs to divide the archive and size each part against 555k words or 2.5M characters, treating both as approximations.